`autoMemoryEnabled` set to `true` in a Claude Code settings file has the same effect as leaving the key out. Auto memory remains on, but the value does not force it on: anything that outranks the key can still turn it off for a session. Examples are the `--bare` flag, safe mode and the `CLAUDE_CODE_DISABLE_AUTO_MEMORY` environment variable. That variable takes precedence over the key for one session in either direction, so it can turn auto memory on as well as off.